A bug-triage agent files tickets through Linear's MCP server. The developer has a plain API key and no OAuth app, and he'd like to stop passing that key along with each request.

Claude Managed Agents (beta) handles this with a `static_bearer` credential stored in a vault, the collection of credentials for one end user. The type fits any MCP server that accepts a fixed bearer token, such as an API key or a personal access token, and it needs no refresh flow. In the Python SDK, given an existing `vault`:

```python
bearer_credential = client.beta.vaults.credentials.create(
    vault_id=vault.id,
    display_name="Linear API key",
    auth={
        "type": "static_bearer",
        "mcp_server_url": "https://mcp.linear.app/mcp",
        "token": "lin_api_your_linear_key",
    },
)
```

At session runtime, the token is injected automatically when the agent connects to `https://mcp.linear.app/mcp`.